**How much the tool search tool saves**

The tool search tool on the Claude API keeps deferred tool schemas out of the prompt prefix, and its benefit grows with the size of those schemas. With about a dozen tools the gain is modest: in the Claude Cookbook's cost optimization example of August 9, 2026, deferring tools saved 429 tokens, from 2,125 down to 1,696. Once tool schemas run past roughly 10K tokens, tool search often pays for itself. MCP servers, which supply tools through the MCP standard, hit that size fast.